**Claude Code 2.1.3: tool hook timeout and unreachable permission rules**

Version 2.1.3 of Claude Code, Anthropic's agentic coding tool, changed the execution timeout for tool hooks from 60 seconds to 10 minutes. It also began detecting permission rules that are unreachable. Warnings about such rules appear in `/doctor` and after rules are saved, and they include the source of each rule together with actionable guidance for fixing it.